A platform engineer at a media company wants one place where developers can find the add-ons her organization has approved for their coding assistant. Claude Code offers plugin marketplaces for this. A marketplace is a curated collection where other developers can discover and install plugins, the bundles of slash commands, agents, MCP servers, and hooks that customize Claude Code. Anyone can build and host plugins and create a marketplace, so she can set one up herself. Anthropic names three uses: sharing plugins with the community, distributing approved plugins across an organization, and building on existing solutions for common development challenges. Her case is the second. Hosting takes a git repository, GitHub repository, or URL with a properly formatted `.claude-plugin/marketplace.json` file.